**Q: Which YUV-to-RGB formulas for Zoom Video SDK frames in WinForms?**

ITU-R BT.601, in integer form. The Zoom plugin's UI Integration Guide for Zoom Video SDK Windows, in the anthropics/knowledge-work-plugins repository, applies these formulas to each pixel inside the C++/CLI method `ConvertYUVToBitmap`, after reading the Y, U and V values from the YUV420 frame:

```cpp
int R = (298 * (Y-16) + 409 * (V-128) + 128) >> 8;
int G = (298 * (Y-16) - 100 * (U-128) - 208 * (V-128) + 128) >> 8;
int B = (298 * (Y-16) + 516 * (U-128) + 128) >> 8;
```

All three subtract 16 from Y and multiply by 298, add 128, and shift right by 8 bits. Red uses V with 409, blue uses U with 516, and green subtracts 100 times the U term and 208 times the V term.